# Worked example: from a planning chat to two Claude Code sessions in Claude Desktop

Maya has planned a date-parsing fix in a claude.ai chat and wants to implement it in the Code tab of Claude Desktop. She is on the current layout.

**Moving the chat.** In the sidebar's list of chats she right-clicks the conversation and selects **Move to Claude Code**, an option that is rolling out gradually. The move succeeds, so a new local session opens and the original chat is archived. Claude Code also saves a copy of the chat on her computer, which stays even if she deletes the chat. Should she want the chat restored, **Move back to Chat** in the session menu does that while the Code session remains.

**A suggestion arrives.** During the fix, Claude spots a broken test helper that is unrelated to date parsing. It suggests that work in the chat, and Maya chooses between a separate session and this one.

**Starting it separately.** She wants the helper handled apart from her fix, with a different permission setting. She clicks **Options** first, which is where the environment, model, worktree, and permissions can be changed, and then **Start session**. Since she began from a local session, the new one uses the same environment by default and appears under the original in the sidebar. An SSH session would behave the same way.

**Looking at the files.** To browse the code herself, she opens the **⋯** menu after the session title, selects **Open in**, and picks an installed editor. The session's folder opens there. Her file manager is the other kind of choice in that list.